Some questions sent to a home-brewing advisor are trivial unit conversions, and others ask why a batch turned sour. Its developer wrote a keyword classifier to guess which ones deserve deeper reasoning, and it guesses badly.

Adaptive thinking in the Messages API hands that judgment to the model: Claude decides whether to think and how much.

```json
{
  "model": "claude-opus-4-8",
  "thinking": {"type": "adaptive"}
}
```

On Claude Opus 4.8 the field matters, since thinking is off without it. On a model that thinks by default, such as Claude Opus 5.6, sending it equals leaving it out, both for behavior and for caching. Claude Opus 4.5 and Claude Haiku 4.5 reject `"adaptive"` with a 400 error. Fable 5.2, 5.1 and 5, Mythos 5.2, 5.1, 5 and Preview, Opus 5.6 through 4.6, Sonnet 5.6 through 4.6, and Haiku 5.5 accept it.